**Skill, command, and subagent hooks in Claude Code's auto mode**

`PreToolUse` and `PermissionRequest` hooks can be defined inside a Claude Code skill, command, or subagent. In auto mode, the permission mode where a classifier reviews actions instead of the user, Claude Code ignores an `"allow"` that comes from a hook defined in one of those places. Such a hook keeps its power to deny a call. One exception remains: an `"allow"` sent together with `updatedInput` still takes effect for the `AskUserQuestion` and `ExitPlanMode` tools. The limit requires Claude Code v2.1.345 or later.